The `compact-2026-01-12` beta header, which enables threshold compaction in the Claude Messages API, adds `usage.iterations` to every response, including those where nothing was summarized. That array breaks usage down by sampling iteration. An entry of type `compaction` shows up only if a new compaction was triggered during that particular request. Sending back an earlier `compaction` block has no additional compaction cost, and in that case the top-level usage fields stay accurate.